**Optional fields of `claude_skill_auto_disabled`**

The `claude_skill_auto_disabled` activity in the Claude Compliance API (`GET /v1/compliance/activities`) records an automatically enabled skill being turned off automatically for a member. Its optional fields include `skill_id` and `skill_name`, which identify the skill. `shared_by_user_id` names the member who shared the skill, for a skill that had been turned on because it was shared. `skill_version` is the version the member had just before the skill was turned off, and it is absent when not known.